A banker who needs Claude to draft a teaser, a process letter, or a confidential information memorandum (CIM) has a dedicated plugin for that work. The same plugin assembles buyer lists, runs merger models, and produces strip profiles. Among Anthropic's financial services plugins for Claude, this is the investment banking add-on, which is added after the financial analysis core plugin because it relies on that plugin's shared tools and connectors.